The build for a podcast show-notes generator breaks right at the top of the file with `CS1024: Preprocessor directive expected`. Its author had pasted two header lines into `Program.cs`, hoping to make the file self-contained:

```csharp
#!/usr/bin/env dotnet
#:package Anthropic@*
```

Both the shebang (the `#!` line) and the `#:package` directive are .NET file-based-app syntax. They fail with CS1024 when the file is compiled through an existing `.csproj`, and this project has one. Either line is enough to cause trouble, so both should be deleted.

The Anthropic C# SDK does not need them in the standard setup. `dotnet new console` and `dotnet add package Anthropic` supply the project file and package reference. `Program.cs` then holds only `using` statements such as `using Anthropic;`, followed by the top-level statements that call the Claude API.